The Monk MCP server, listed in the Claude marketplace for interacting with the Monk Finance Platform, includes five customer-related tools among the ten on its listing. Three of them use the `get_` prefix: `get_customer`, `get_customer_activity` and `get_customer_by_stripe_id`. The remaining two use the `list_` prefix: `list_customers` and `list_customer_balances`.